**Choosing a status code for an MCP authorization error**

A Model Context Protocol (MCP) server that rejects a request for authorization reasons is required to pick the HTTP status code matching the cause. Under MCP authorization version 2026-07-28, which applies to HTTP-based transports, a malformed authorization request maps to 400 Bad Request. Scopes that are invalid, or permissions that fall short, call for 403 Forbidden. When the token is invalid or authorization is still needed, the answer is 401 Unauthorized.